Weeks 3 and 4 complete the thirty-day playbook in the Claude Code champion kit, a loose plan that the champion (the engineer promoting Claude Code) can adjust freely. In Week 3 the champion offers two or three short pairing sessions and consolidates the most common questions and answers into a pinned FAQ message. Success looks like repeat usage, with the same colleagues returning rather than trying once and stopping. In Week 4 the champion identifies a second champion and gives their lead or administrator a brief summary of what is and is not working. The signal is that other people answer channel questions.